A section under a heading in Claude Docs can be folded away and opened again from the keyboard. Place the cursor in a heading that has something under it, then press Ctrl+Alt+Enter on Windows or Cmd+Option+Return on Mac. Headings themselves come in six levels, set with Ctrl+Alt+1 to Ctrl+Alt+6 (Cmd+Option+1 to Cmd+Option+6 on Mac). For normal text, the shortcut is Ctrl+Alt+0, or Cmd+Option+0 on Mac.